**`OutputConfig::new().format()` in the Claude Rust SDK**

`OutputConfig::new().format(format)` produces the value that `.output_config()` takes on `MessageCreateParams::builder()` when a request uses structured outputs. For a raw JSON schema, `format` is a `JsonOutputFormat`, created by handing `JsonOutputFormat::new()` a schema written with the `json!` macro from `serde_json`.

```rust
let format = JsonOutputFormat::new(json!({
    "type": "object",
    "properties": { "sku": { "type": "string" } },
    "required": ["sku"],
    "additionalProperties": false,
}));

let params = MessageCreateParams::builder()
    .model(Model::ClaudeOpus5_6)
    .max_tokens(1024)
    .messages([MessageParam::user("Restock item B-220.")])
    .output_config(OutputConfig::new().format(format))
    .build();
```

The API returns a 400 error for unsupported schema features, and `additionalProperties` must be `false` on every object.